One of Marcus's ads for his driving school is finally bringing in students, and he asks the obvious question: why not double the spend tomorrow?

The Change Playbook of the ad-manager skill in Anthropic's small-business plugin sets conditions for raising a budget. Cost per result should be stable or improving, frequency (how often the same person sees the ad) should be under 3, and the campaign should have 30+ days of history. Even then, the increase should be no more than 20-30% at a time.

The playbook's reason is that larger jumps reset the ad platform's learning, and results get worse before they get better. Claude is told to say this to the owner, who will otherwise ask exactly what Marcus asked. The playbook's example raises a daily budget from USD 60 to USD 75 and notes of efficiency, "It usually slips a little."